**One check, two messages: install time and load time**

An installed Claude Code plugin listed as `failed to load` with `Plugin source path refused: ./my-plugin does not stay inside its marketplace directory` has failed the check that its marketplace entry's source path resolves within the marketplace. That text comes from `claude plugin list`. A plugin not yet installed fails the same check earlier, when `claude plugin install` starts its report with `Cannot install my-plugin@my-marketplace: its marketplace entry path does not stay inside the marketplace directory`.